**Note for C# and Go developers: searching sandbox code for vault writes**

If your C# or Go code runs in a `limited` cloud sandbox on Claude Managed Agents (beta, header `managed-agents-2026-04-01`), its vault writes need to leave the sandbox. Field names in these SDKs are capitalized, so search for `Refresh`, `Auth`, `DisplayName` and `Metadata`.

*Matches on `Refresh`.* Creating or updating an `mcp_oauth` vault credential with a `Refresh` block (`refresh` elsewhere) returns 403 today with any organization's key. It is one of three kinds of call that fail before December 14, 2026. The second is validating an `mcp_oauth` credential, which gives 400 for the session's organization and 400 or 403 for another. The third is changing memory stores or memories, which gives 403.

*Matches on `Auth`.* Without a `Refresh` block, creating an `mcp_oauth` or `static_bearer` credential or updating its `Auth` (`auth` elsewhere) returns 403. Creating an `environment_variable` credential or updating its `Auth` does too.

*Matches on `DisplayName` or `Metadata`.* Cosmetic edits get no exemption. Changing only these fields on a credential returns 403, as does creating or updating the vault itself. In shared repositories, look for `displayName` in Java and PHP, and for `display_name` and `metadata` in other code.

The last two groups follow a split schedule. With another organization's key, the 403 reaches sandboxes in stages from December 14, 2026. With the session's organization's key, it starts at a later date.